**`POST /v1/vaults/{vault_id}/credentials`**

`POST /v1/vaults/{vault_id}/credentials` is the Create a Credential endpoint among the Claude API's beta vaults endpoints. It adds a new credential to a vault, which is where credentials are stored. The string path parameter `vault_id` identifies the vault that receives the credential. Three request headers are optional: `anthropic-version` (a string), `anthropic-beta` (an array of `AnthropicBeta` values) and `anthropic-workspace-id` (a string).

```http
POST /v1/vaults/{vault_id}/credentials
```